**Review notes on a teammate's Claude Code skill**

These comments respond to a draft skill for Claude Code. A skill is guidance written in a SKILL.md file that Claude Code reads automatically when a request matches. The draft covers the team's release checklist.

**Comment 1, on the description.** The description says little about what the skill is for. Please rework it. Writing effective skill descriptions is one of the topics in the Claude Academy course "Introduction to agent skills".

**Comment 2, on tools.** You asked how to approve in advance the tools this skill relies on. The setting for that is `allowed-tools`, whose purpose is to pre-approve tools. The same course teaches it together with descriptions, so both of these comments can be handled in one sitting.

**Comment 3, on size.** Everything currently sits in one long file. A larger skill can be organized with progressive disclosure, reference files, and executable scripts. Consider which parts of the checklist would suit a reference file and which would suit a script.

**Comment 4, on testing.** After the restructuring, check the skill again before merging. If something goes wrong, the skills validator and the following command are the tools for diagnosis:

```
claude --debug
```

They are used for triggering, loading, priority-conflict, and runtime issues. If you ask for another review, say which of those four kinds you are seeing.